**Gateway wants `Authorization: Token <key>`, not `Bearer`. Doable on self-hosted Claude Managed Agents?**

Yes. Two settings shape how the server presents the model gateway credential under `inference.provider: gateway`. `inference.credentials.send_as.header` picks the request header and defaults to `Authorization`, so you can leave it alone. `inference.credentials.send_as.scheme` is the word in front of the credential, and that's the one to change:

```yaml
inference:
  credentials:
    send_as:
      scheme: Token
```

The scheme's default depends on the header. Under `Authorization` it is `Bearer`. If you set `send_as.header` to any other name, the default becomes no scheme at all, so the header carries the bare credential unless you set `send_as.scheme` yourself.